**Spans whose parent never arrives**

A custom OpenTelemetry collector receiving Claude for M365 data can end up with spans that point to a missing parent, in a turn with no recorded prompt. One cause is a task pane in Excel, PowerPoint, Word, or Outlook that closed or reloaded before the turn finished. Most interrupted turns do deliver their root span, with an error status, but some Office apps close the pane without notifying the add-in, and browsers cap requests sent at close to 64 KB in total. The absent root span is `agent.query`.